**Q: A colleague says Claude asked for an extra identity check and it didn't go through. Can I find out what they tried and why it failed?**

Look for a `step_up_authentication_failed` activity in the Claude Compliance API's feed. Step-up authentication is the additional identity check used to confirm a sensitive action, and this activity records that such a check failed.

```
GET /v1/compliance/activities?activity_types[]=step_up_authentication_failed
```

Two fields answer your questions. The `method` field is the verification method the user attempted, and it is `"device_key"`, `"webauthn"` or `"unspecified"`. The `reason` field says why the attempt failed, with the values `"challenge_rejected"`, `"verification_failed"` or `"unspecified"`. A record with `method` set to `"webauthn"` and `reason` set to `"verification_failed"`, for example, shows a WebAuthn attempt that failed verification.